Claude for Foundation Models handles images without a separate interface of its own. The Swift package, in beta for iOS, macOS, visionOS and watchOS 27, takes image content that you pass through the standard session API of Apple's Foundation Models framework and converts it to the Claude API's image format. This applies to models whose capabilities include image input, which are the ones that declare the framework's vision capability.